`BetaComputerConfirmContext`, imported from `anthropic.tools.computer`, is the argument type of a `confirm` callback for the Anthropic Python SDK's beta computer toolset (`computer_toolset_20260801`). Its `member` attribute holds the tool name, and `input` holds the tool's input. The callback returns a `bool`. The pattern below approves calls that are not keyboard tools and carry no `text`, and sends everything else to `ask_user`, a function you write.

```py
import json
from anthropic.tools.computer import BetaComputerConfirmContext

def confirm(context: BetaComputerConfirmContext) -> bool:
    if context.member not in {"type", "key", "hold_key"} and not getattr(context.input, "text", None):
        return True
    return ask_user(f"Allow {context.member}?\n{json.dumps(context.input.to_dict(), indent=2)}")
```